**`<claude-code-hint />` from a Node.js CLI**

The `<claude-code-hint />` tag asks Claude Code to offer a plugin install. A Node.js CLI writes it to stderr after checking `process.env.CLAUDECODE`, the variable Claude Code sets in the commands it runs:

```javascript
if (process.env.CLAUDECODE) {
  process.stderr.write(
    '<claude-code-hint v="1" type="plugin" value="example-cli@claude-plugins-official" />\n',
  )
}
```

Replace `example-cli` with the plugin's name in the official marketplace. Hints work only for plugins listed under one of Anthropic's official marketplace names.